Bertrand, a data engineer at a weather service, starts a job that uses files in S3 and includes his first instructions in the same request. The call succeeds, but the working environment never comes up. Should he send the instructions a second time?

He should not. His request went to Create Session in Anthropic's beta API:

```http
POST /anthropic/v1/sessions
```

In a session that has an `s3_mount` or `s3_object` resource, a request with `initial_events` tries to start the sandbox and does not wait for it. If the sandbox does not start, the session is still created, which is why Bertrand saw a success. The messages that the session accepted in `initial_events` are kept even though the sandbox did not start, so he does not send them again.